# Questions about consent in the `Workflow` tool

These answers concern Anthropic's orchestration mode example for the Claude API, in its Python SDK version, which runs `claude-opus-5-6` at `xhigh` effort. Orchestration mode is a session-level switch that the application flips with mid-conversation system messages, which only certain models and platforms support. It is not an API parameter.

**What does the `Workflow` tool do?**
It is a custom tool defined by the application. It breaks a large task into independent subtasks, runs them as parallel agents and gathers what they return. Its input is a single required array of prompt strings:

```python
"input_schema": {
    "type": "object",
    "properties": {
        "subtasks": {
            "type": "array",
            "items": {"type": "string"},
            "description": "Independent subtask prompts to run as parallel agents",
        }
    },
    "required": ["subtasks"],
},
```

**When is the model allowed to call it?**
The tool description permits two cases only: the user explicitly asks for a workflow, or a system message confirms that orchestration mode is on.

**What changes while the mode is on?**
The opt-in becomes standing. The description tells the model to write and run a workflow for every substantive task by default and to lean toward adversarial checking of findings. Two exceptions remain, conversational turns and trivial mechanical edits, where it works alone.

**What happens after the mode is turned off?**
Once a system message says so, the description sends the model back to the ordinary opt-in rule. A user can still get a workflow by asking for one.

**Should the model fan out immediately?**
The description offers a hybrid as a useful default. The model first scouts inline to find out what the list of work is, and then distributes that list across parallel agents.

**Is there a cost?**
Yes. One request can spawn many subagent conversations, which multiplies token usage.